One organization still runs a research preview tunnel in claude.ai and wants to leave the preview. Another has a Claude Enterprise MCP tunnel in front of its private Model Context Protocol (MCP) servers and wants to upgrade the stack's release. The first organization has to ask its Anthropic account team for access before upgrading, even though it already sees the **Tunnels** page. Both cases fall under migration for Claude Enterprise MCP tunnels.